A ferry operator's timetable agent needs two labels on each outgoing model call: a constant route number, `0042`, and something that shows which conversation the call belongs to.

The `inference.headers` setting of a self-hosted Claude Managed Agents server covers both. It is a map of header name to value, set only in the YAML settings file, and the server adds its entries to every model call. A value is either fixed text or a per-call lookup written as `{ from: <source> }`. The operator's entries, with header names of its own choosing, look like this:

```yaml
x-route: "0042"
x-session: { from: session_id }
```

The quotation marks matter. Quote every fixed value, because the server refuses to start on an unquoted value that YAML doesn't read as text, and both `0042` and `true` are examples. The `session_id` source supplies the ID of the session.